A security engineer at a video streaming company sees an alert in the SIEM, the system that collects the company's security logs, about a sign-in from an unfamiliar address. To learn what that person did in Claude, she has been eyeballing two exports side by side.

The Compliance API's Activity Feed, which records who did what and when, carries fields that let her replace the manual comparison with a join. Each `Activity` record can be matched to SIEM data on these keys:

- `actor.user_id`
- `actor.email_address`
- `actor.ip_address`
- `actor.user_agent`
- `created_at`

For this alert, matching `actor.ip_address` and comparing `created_at` with the alert time surfaces related events such as authentication, file uploads, or administrative actions. The user ID and email address tie them to a person. The joined records contain no prompt or response text, because the feed doesn't capture it.